A help-desk tool at a publishing house answers the question "why can't I use this plugin?" Its developer finds company plugins that hold no access rule of their own and needs to know what applies to them.

The answer sits on the plugin's marketplace, the collection it belongs to. In the Claude Enterprise Plugins API, the marketplace object has `default_installation_preference`. For an organization marketplace, it is the organization-wide value for every plugin in it without its own setting. If nobody ever set it, the value is `not_available`, which the tool can report as a likely cause.

For a member's personal marketplace, the field is `null`, and the tool should not read that as a missing default. `GET /v1/organizations/plugin_marketplaces/{marketplace_id}` with the `read:plugins` scope returns the field.